Output that never conformed to its schema ends a streaming Claude tool loop with an error, and no retry follows. The rule holds for turns with a tool call and for turns without one, so this check in the beta TypeScript tool runner stands apart from any test for a `tool_use` block. The application throws its own error class, which the retry handler rethrows. The condition is written with a cast and looks for the stop reason `schema_enforcement_failed`:

```typescript
class TruncatedToolInput extends Error {}

const message = await messageStream.finalMessage();
if ((message.stop_reason as string) === "schema_enforcement_failed") {
  throw new TruncatedToolInput("output never matched the schema");
}
```